**Q: Code review suggested relabeling resources in Anthropic's Google Cloud Terraform file to match our conventions and dropping `prevent_destroy`. Any objection?**

Reject both edits. `customer-bucket-setup-gcs.tf` builds the bucket for customer-owned storage in Enterprise Frontier Safeguards (beta), and changing what it created can lose data or end Anthropic's access to your bucket.

Labels are on the list of things to leave alone, together with the file's rules, roles and grants: don't change or remove any of them. `prevent_destroy` also has to stay in the file.

The same caution covers two Terraform commands. Never run `terraform taint` or `terraform apply -replace=...` on a grant.